**Q: I'm new to Anthropic's Claude for Financial Advisors plugin. What is the alts-brief skill supposed to give me?**

It prepares a meeting-ready brief on alternative investments ("alts") ahead of a client review. The subject can be a client, a household, an IRA, a trust or a named account. The brief covers three things: what is on platform, how those holdings are tracking against the client's goals, and what needs attention. It places that picture beside the liquid book, so that you see the whole household and not the alts sleeve in isolation. The skill is part of the Claude for Financial Advisors plugin, which Anthropic publishes in the GitHub repository anthropics/claude-for-financial-advisors.